A `Bash` deny rule in Claude Code's `permissions.deny` setting is matched against the command as Claude writes it. The rule `Bash(curl *)` therefore blocks commands that start with `curl`, but it doesn't stop `/usr/bin/curl`, which calls the program by its full path, or `sh -c 'curl …'`, which runs it through another shell.

```json
{
  "permissions": {
    "deny": ["Bash(curl *)"]
  }
}
```